An old conversation that can't be found in the VS Code extension's Session history, sessions list or **Archived sessions** group may no longer exist. The cause is a default in Claude Code, which removes sessions (its saved conversations) after 30 days. Archiving gives no exemption, since archived sessions are deleted under the same 30-day default.